**Q: A program I ran under srt's MXC backend popped up a window on my desktop. Is that supposed to be possible in a sandbox?**

Yes, it is a known limitation. Under the MXC backend of the Anthropic Sandbox Runtime (srt) on Windows, sandboxed programs can open windows on the desktop, because UI is on for every command.

UI stays on for a practical reason. With it off, any program that loads `user32` or `gdi32` fails at startup with `0xC0000142`, and that group includes PowerShell, git, node and most other tools. Enabling UI does not open everything, though: clipboard access and input injection stay blocked.